A mother uses the Tinyphone plugin with Claude to keep her teenager's iPhone to a short list of apps. One evening she asks in the chat to read his messages and look through his photos. She needs a straight answer about whether that is possible. The plugin includes a skill for such moments, `tinyphone-cannot-do`. Its listing in the Claude marketplace describes it as "What Tinyphone cannot do, so an assistant says so instead of pretending." It is meant to be used when, for example, a person asks Tinyphone to set up a phone from the chat, or to read messages, photos or where someone is. Her request about messages and photos is among those cases, so the skill's purpose is for the assistant to tell her plainly that Tinyphone cannot do it.